Skills, the instruction folders that teach Claude specific tasks or workflows, have a particular role for people who build MCP integrations. Anthropic's "Complete Guide to Building Skills for Claude" says that for these builders, skills add "another powerful layer." The job of that layer, in the guide's words, is helping to turn "raw tool access into reliable, optimized workflows."